**What kinds of entries can go in a predefined agents list in the Anthropic Terraform provider? Any drift gotchas?**

Each entry in `predefined_agents` on the `anthropic_beta_agent` resource offers two optional nested attributes, `agent` and `self`. This holds for both lists under `multiagent.multiagent_20261001`: the one in `subagents.enabled` and the one in `workflows.enabled`. An `agent` entry takes an `id` and a `version`, while `self` has no fields. The drift warning concerns `self`: if a `self` entry is replaced with another agent outside Terraform, the Terraform plan does not show the change. In this example, `reviewer` is another `anthropic_beta_agent` resource:

```terraform
predefined_agents = [
  { agent = { id = anthropic_beta_agent.reviewer.id } },
  { self = {} },
]
```